# Worked Example: A Full Setup of legal-builder-hub

Suppose a lawyer runs `/legal-builder-hub:cold-start-interview` in the `legal-builder-hub` plugin from the anthropics/claude-for-legal repository. The steps below follow what the skill instructs Claude to do.

**The preamble.** Claude states that the plugin finds, installs and manages community-contributed legal skills. It adds that a practice-area workflow comes from installing a `legal-*` plugin directly and that `/legal-builder-hub:registry-browser` shows what is available.

**The choice.** The lawyer picks full setup, about 15 minutes. That adds a calibrated starter pack, update notification preferences, an industry/team-size signal, and a trusted-sources policy in `allowlist.yaml` with registries, publishers and licenses seeded from the deployment context.

**An earlier remark.** The lawyer had mentioned the firm earlier in the conversation, so Claude asks before folding that in. The profile is built only from the lawyer's answers, without personal Claude history, other conversations or the home-directory CLAUDE.md, and nothing is added unless typed or approved.

**Different kinds of question.** Practice area and industry are tapped through. For what the lawyer does most, Claude says that a typed answer is needed and waits for it.

**Written material.** If a question touches something likely on file, such as a company description or jurisdiction list, Claude asks, "Paste a link or a doc, or give me the short version".

**A stated threshold.** The lawyer names a threshold that conflicts with Claude's understanding. Before saving, Claude raises it:

```
You said the threshold is X; my understanding is Y — can you confirm which goes in the profile? [premise flagged — verify]
```

The same check applies, where Claude can perform it, to rule citations, statute numbers, case names, deadlines, jurisdictions and registration numbers. The skill explains that a wrong fact in CLAUDE.md propagates into every future output.